`beta_claude_tag_bundle` is the Bundle object of the Claude Tag API, which is in beta and open to Claude Enterprise organizations only. It lives on `beta/organization/claude_tag/bundles` and holds three things about a Bundle: the name, the description, and the instructions. The access that the Bundle grants is not part of this object.